Archiving a message, starring or unstarring it, marking it read or unread, and adding or removing a label are the mailbox actions open to a TypeScript listener in the Claude Agent SDK email-agent demo (anthropics/claude-agent-sdk-demos). The calls are `archiveEmail`, `starEmail`, `unstarEmail`, `markAsRead` and `markAsUnread`, each given an `emailId` string, plus `addLabel` and `removeLabel`, which also take a `label` string. Every one resolves to `Promise<void>` and belongs to the `ListenerContext` interface.

```typescript
await context.addLabel(email.messageId, "Finance");
```